A solo founder is building a chat feature on Anthropic's models and has also just changed a plugin, and he doesn't want to quit Claude Code to see the change take effect. Claude Code 2.1.69 added something for each need. The `/claude-api` skill is for building applications with the Claude API and the Anthropic SDK, which matches his chat feature. For the plugin, the new `/reload-plugins` command activates pending plugin changes without restarting. He types it in the running session:

```
/reload-plugins
```

The pending changes then become active, and he carries on in the session he already has open.